The Corp Dev (corporate development) tear sheet in the S&P Global tear-sheet skill is an analytical document about strategic fit. It shows how a target company's products, customers, technology and operations overlap with or complement those of the acquirer. The skill contrasts it with the investment banking IB/M&A profile, which tells a strategic story for a pitch. Corp Dev readers already know their own company, so the profile helps them look at the target through one question: "should we buy this, and what would integration look like?"